Web tools, MCP servers and sub-agents give an agent network routes outside its sandbox, and the signed ceiling in the claude-quickstarts `openshell-policy/` demo does not govern them. For that reason the dispatcher will not serve a session whose agent has any of them. An agent can also be refused with `does not list agent agent_...` when `profiles.<name>.agents` is set without its id; adding the id or sending its sessions to another environment resolves that. For the outside routes, either disable them on the agent or, provided the user accepts it, set `profiles.<name>.outside_routes: true`.